# Design note: bad tool calls become tool results

The Claude Cookbook's zoom tool notebook (published November 22, 2025) included a tool loop written by hand with the Anthropic Python SDK. It treated the SDK's `tool_runner` as a convenience whose work can be reproduced with ordinary `client.messages.create` calls. The gain from writing it out is control over edge cases: token-capped turns, server-paused turns, turns that produce no answer, and unknown tool names. This note covers one design choice in that loop, which is that a faulty call from Claude is reported back as a `tool_result` and the conversation continues.

Three faults are handled.

**Unknown tool.** Calls are dispatched explicitly on `block.name`, which is also the place to route more tools to their handlers later. A name with no handler receives the result below, so that a model which hallucinated a tool can recover:

```python
{
    "type": "tool_result",
    "tool_use_id": block.id,
    "content": f"Unknown tool: {block.name}",
    "is_error": True,
}
```

**Invalid image.** The arguments arrive as a dict in `block.input`. The optional `image_index` selects which image to zoom into and defaults to 0. An index outside the list yields a text result.

**Malformed arguments.** A call may lack a coordinate, for instance when the turn was cut off mid-call. The resulting `TypeError` is caught and turned into text, so the model can fix the call and the loop stays alive.

```python
inputs = dict(block.input)
image_index = inputs.pop("image_index", 0)
if not 0 <= image_index < len(originals):
    result = [{"type": "text", "text": f"Error: image_index {image_index} is out of range"}]
else:
    try:
        result = handle_zoom(originals[image_index], views[image_index].size, **inputs)
    except TypeError as e:
        result = [{"type": "text", "text": f"Error: invalid zoom arguments ({e})"}]
```

In this code `handle_zoom` crops from the original image in `originals`, and `views` holds the resized copies that Claude was shown.